**Grouping tool time under the right parent**

For an internal code-review bot, a developer wants a report that shows which tool calls belong to which stretch of the agent's work. Her first attempt matches calls to turns by comparing timestamps, and the logic is fragile. The bot runs on the Claude Managed Agents beta (header `managed-agents-2026-04-01`) in sessions with async tools.

OpenTelemetry spans already carry the relationship. A span is a timed unit of work in a trace, and it can have a parent. With async tools, the span of a call that the API runs is a child of the turn span in which the call runs. She can group those call spans by parent and drop the timestamp matching. Grouping by script is not possible through spans, because a script has no span. A turn span covers one period of `running`, so one turn can supply more than one parent.